**Q: Before installing the Cognee Memory plugin, I want to know at which points it runs inside Claude Code. Which events does it hook into?**

Hooks are handlers that run at specific events, and the Cognee Memory plugin's marketplace listing shows eight of them:

- `SessionStart` runs when a session starts.
- `SessionEnd` runs when a session ends.
- `UserPromptSubmit` runs when a prompt is submitted.
- `PreToolUse` runs before a tool call.
- `PostToolUse` runs after a tool call.
- `PreCompact` runs before a conversation is compacted.
- `Stop` runs when Claude finishes responding.
- `StopFailure` is listed without a description.

The listing also says that the plugin relies on hooks to search session memory automatically on every prompt.